For six rounds, a developer tuning an invoice-extraction tool on Claude has picked the best prompt, model or effort setting by its score on a folder named "test". He plans to report that final score to his manager as the expected result.

The folder's name is misleading. In an eval-driven search over Claude prompts, models or effort, the split whose score picks the winners each round is a selection set. It is not a holdout, meaning data that played no part in choosing. Selections scored on the data that chose them overstate the win.

The sound procedure is to pre-register confirm runs: decide in advance which runs will produce the headline number, and report that number instead of the per-round selection scores. He should also expect train-to-holdout shrinkage, so a confirmed result somewhat below the selection score is the anticipated outcome.